Writing a coverage checklist for a news aggregator's prompt filter, a developer lists everything Claude might read: typed messages, saved preferences, project instructions, project documents, code selected in an editor, the system prompt and tool definitions. He plans to tick every row.

The filter runs on Inference hooks, which send a Claude Enterprise organization's governed requests to its AI security server for an allow or deny verdict. The rows fall into three groups.

Message text, tool calls and their results, and text extracted from attachments are visible to the server. System prompts and tool definitions are never sent, so no rule can depend on them. Content that a user provides outside a message, such as saved preferences, project instructions, project documents or selected code, might not be inspected, so those four rows can't be ticked as reliably covered.